To route a self-hosted Claude Managed Agents server's model calls through your own gateway, you must tell the server four things: where calls go, which request format the gateway accepts, how model IDs translate, and where the credential comes from. The server assumes no value for any of them. In that order, the keys are `inference.gateway.url`, `inference.gateway.format`, `inference.gateway.model_map`, and `inference.credentials.supplier`. These keys, along with the other model gateway settings, apply only when `inference.provider` is `gateway`.